`json.dumps` is a good fit for building the prompt in a `confirm` callback of the Anthropic Python SDK's beta computer toolset (`computer_toolset_20260801`), because it escapes every non-ASCII and control character. The callback approves or refuses each desktop action, and it should show the approver both the tool and its input with all invisible characters escaped. The model may be relaying content from the screen, and what the approver reads must be what runs.

```py
import json

def confirm(context) -> bool:
    # ask_user is your own function for prompting a person
    return ask_user(f"Allow {context.member}?\n{json.dumps(context.input.to_dict(), indent=2)}")
```